A vending-machine restocking console checks stock levels at one site after another. The work is routine, so the developer wants no reasoning from Claude, but operators complain that the screen looks frozen during long runs. His workaround is a timer that prints "Still working."

The Claude API has two thinking types that produce no reasoning in a tool loop, and they differ in what else comes back. With `"between_tools"`, there is no reasoning before the first call and none after a tool result, but progress updates come back with text after a tool result. A progress update is a remark from Claude that is carried in a `thinking` block. With `"disabled"`, no thinking appears in either place.

For this console, `"between_tools"` supplies text to show operators as results arrive. It shouldn't be chosen when actual reasoning between calls is wanted, because it provides none.